A survey summarizer built on Claude turns cancellation feedback into short reports. Its developer drafted a rigid script for the reviewing subagent: open the transcripts in file order and comment on each one. The suggestions that come back are scattered.

Eval hill-climbing (`/claude-api hillclimb`) does not prescribe a reading order. The analyzer, a subagent that proposes each round's change, first scans the scores for the train cases (the portion of the eval it is allowed to study) and uses them to pick which transcripts to open. From there it reads however it likes. It can sort by the target metric, diff low scorers against high scorers, correlate across metrics, or spot cases stuck flat across rounds. The freedom ends at the train split: test transcripts stay closed. The analyzer returns a proposed change and a short rationale citing specific traces.